A platform engineer at a logistics firm bundles every client add-on inside one in-house wrapper class. He placed the piece that continues cut-off Claude replies in there too, and now his server-side conversations end early and his tool loops disregard the cap he set.

The wrapping is the cause. In the Anthropic Python SDK, `BetaAutoResumeMiddleware` (beta) finishes turns that stop early, but it has to be passed directly to `middleware` or to `with_middleware()`. Inside another middleware, message threads (beta conversations kept on the server) do not resume, and tool runners ignore its limits.

The fix is to lift it out of the wrapper and register it on the client:

```py
from anthropic import Anthropic, BetaAutoResumeMiddleware

client = Anthropic(middleware=[BetaAutoResumeMiddleware(max_resumes=3)])
```

Those two lines turn automatic resuming on, here with at most three resumes per turn.